An overnight market-research agent on the Claude API sometimes writes far more than needed across its many steps. The developer set `max_tokens` and is puzzled that total output over the whole run still balloons.

`max_tokens` is a stop, a limit enforced from outside the model. The API applies it to one response, and the model can't see it. It is a backstop: with thinking on it covers thinking and tool calls as well as text, so a low value can end a request before any answer appears.

The matching signal, a count the model can see, is a task budget. It is one allowance shared by every request in the loop, which the model watches counting down, though nothing enforces it. It suits unattended loops like this one. A budget that is too tight can cause early stopping, and changing it mid-task invalidates the cache.